Security teams can view posture risks, data risks, and compliance risks in their organization's Claude use through an agentless approach. That view comes from Cloudflare's CASB (cloud access security broker) integration, which is built on the Claude Compliance API. A Claude Enterprise organization starts by having its Primary Owner enable the API and then creating an access key, while a Claude Platform customer contacts its Anthropic sales team.